Victor has built a Claude workspace for the public health statistics unit and arranged for the right staff to land in it. The unit chief asks whether her team can start work, and Victor realizes he never allotted the workspace any places for people.

In Claude for Government, a newly added organization needs seats before people can use it. An organization is a workspace holding a set of users and a set of seats, funded by one billing account, its credit and seat pool. As tenant administrator, Victor gives the organization seats on the Seats page. If the billing account he chose has no pool of seats, that route doesn't apply, and the organization needs a seat tier of its own instead. Whether the account has a pool of seats determines which step Victor takes.